An engineer reviewing a finance team's automation asks which call gives a raw wallet address a readable name in the TRES Finance address book, and what it returns.

The call is the GraphQL mutation `setCustomAccountName(identifier: String, labelValue: String)`. Its `identifier` argument is the blockchain address, and `labelValue` is the contact name to attach. The tres-import-contacts skill in the TRES Finance plugin for Claude Code sends it once for each validated row and requests `accountTxsSummary { accountIdentifier displayName }` in the response:

```graphql
mutation SetContactName($identifier: String, $labelValue: String) {
  setCustomAccountName(identifier: $identifier, labelValue: $labelValue) {
    accountTxsSummary {
      accountIdentifier
      displayName
    }
  }
}
```

The variables for one row have this shape:

```json
{
  "identifier": "<the address>",
  "labelValue": "<the contact name>"
}
```

Tags are not part of this call; the skill sets them with a separate mutation.